**Q: I heard Claude's Microsoft 365 support amounts to an Excel add-in and nothing else. True?**

A: No, it covers more than Excel. Teams can use Claude within Microsoft 365 in two ways. Add-ins from the Microsoft Marketplace put Claude inside four apps: Outlook, Excel, PowerPoint and Word. Separately, the Microsoft 365 connector lets Claude search and analyze content in Outlook, Teams, SharePoint and OneDrive, and it can be used from chat, from Claude Cowork or from the add-ins themselves. Anthropic describes both routes in its guide "Claude for the financial industry". Outlook appears in both lists, while Teams, SharePoint and OneDrive are reached through the connector.